**What happens at route number 101**

A Claude Enterprise tunnel stack that has 100 routes, each mapping a name to an internal server, has no room for another. Adding a 101st leaves the tunnel client unable to connect. The failure is total: none of that client's routes work, so the MCP servers behind the first 100 become unreachable through it as well. The cause is the tunnel client's route limit, which is exceeded by any count above 100.